**Just checking my understanding: once Claude is allowed to make changes from a pipeline job, it still can't push straight to main, right?**

Correct, under the setup that Anthropic's AI-native SDLC playbook (August 2026) describes in its CI/CD play. Write steps, such as fixing lint, updating generated docs, or addressing review comments through @claude mentions, are added behind the existing gates. Whatever the agent writes arrives as a pull request through branch protection, and the agent has no route to push to main. Execution is sandboxed as well: agent jobs run in containers under a network policy, use short-lived scoped tokens, and hold no production credentials by default. The playbook introduces these write steps after the read-only ones, such as triaging failed builds.